**Q: One of my scheduled Managed Agents runs failed on a rate limit. I figure that paused the whole schedule and I need to restart it, same as any rejected session?**

No restart is needed. In the Claude API's Managed Agents beta, a deployment run with error type `session_rate_limited_error` means session creation was rejected due to rate limiting. The deployment's schedule keeps firing, and subsequent runs may succeed.

A different type, `session_creation_rejected_error`, means the request to create the session was rejected with a non-retryable validation error. The two deserve separate handling when you read runs from `GET /v1/deployment_runs`: a rate-limited run may be followed by a successful one, while a validation rejection calls for reading the error's `message` instead of retrying.